Signing in to AWS worked when Felix ran the command in a terminal, yet it failed whenever Claude Desktop was opened by double-clicking it in Finder. Felix supports the Macs at a media agency with a third-party (3P) deployment, where the AWS command-line tool is installed outside the usual locations.

This matches a problem fixed in Claude Desktop v1.13576.0, released on 2026-06-16: `aws sso login` failed when the app was launched from Finder on macOS and the AWS CLI was not on the default search path. The release added the `inferenceBedrockAwsCliPath` managed configuration key for 3P deployments, which sets the AWS CLI's absolute path. Felix finds where the CLI is installed on the agency's Macs and enters that full path as the value of `inferenceBedrockAwsCliPath` in the managed configuration.